Duplicate lookups, repeated deliberation and tool calls that a task never needed can often be traced to a few words in a Claude prompt. In measurements, the unneeded tool calls came from "be maximally thorough" and raised cost per eval case by 39%. The duplicated lookups and re-deliberation came from "verify twice", which pushed it up by 48%. Short phrases of this kind are known as action-triggering instructions, the costliest class of prompt pattern.